An energy-market newsletter wants to pull axes, bars and labels out of several years of published charts. Its developer is deciding whether Claude can supply the positions and how far to trust them.

Claude can locate and label regions of an image, returning bounding boxes for chart elements as well as tables, form fields and UI components. Chart parsing is one of the jobs this suits, along with OCR pipelines, form extraction and UI element location.

Claude's spatial reasoning has limits, though, and two habits give the best accuracy. First, state the expected coordinate format in the prompt, for example: "Return the bounding box of each axis label as `[x1, y1, x2, y2]` (top-left and bottom-right corners) in pixel coordinates." Second, draw the returned boxes over a sample of charts and inspect them by eye before processing the archive at scale.